Managing many organization-owned plugins from one marketplace-level default works only for plugins that hold no organization-wide setting of their own. For a plugin that does hold one, a Claude Enterprise administrator deletes the `organization` installation setting through the Plugins API. The plugin adopts the marketplace's current default and tracks each later change to it, while any group-specific settings stay as they were. The plugin field that confirms the new state is `organization_installation_preference_inherited`, which now reads `true`.